**If Inference hooks reports `not_applicable` for labels, I assume the file can't contain anything labeled. Safe to allow?**

That assumption is wrong. In Claude Enterprise Inference hooks file checks (beta), `not_applicable` in `sensitivity_labels.type` says only that Anthropic doesn't read Microsoft Purview labels from that kind of file. Images and text files are examples. Labels give you no information about such an upload.

A person can also produce this answer: placing a labeled document inside a ZIP file does it. Your AI security server should therefore pick allow or deny using the other fields of the file frame, which is the verdict request sent for the upload. If you have **Send file content** on and the frame includes the file, use its content as well.